**Finding out why a runner has no tools**

Adaeze operates Claude Code self-hosted runners for her engineering group. On one host, Claude has no access to the issue tracker's MCP server, the connection that supplies those tools. She has been comparing configuration files between machines line by line.

The runner's log is a faster place to look. Claude Code 2.1.352 (December 17, 2026) added self-hosted runner log warnings for four situations: a broken `managed-mcp.json`, invalid managed settings, `mcpServers` placed in `settings.json`, and a host's MCP server that fails or needs a sign-in.

In her case, a colleague had put an `mcpServers` entry in `settings.json`. It is ignored there, and the log on 2.1.352 or later carries a warning about it.